# Troubleshooting: a Rust SDK error on a request with a large `max_tokens`

**Applies to:** the Anthropic Rust SDK (beta) for the Claude API.

**Symptom.** A request sent with `client.messages().create(params)` worked with `max_tokens` set to 1024. After the value was raised to something large, such as 64,000, the call returns an error.

**Cause.** The SDK returns an error when a reply with a large `max_tokens` value isn't streamed. Requests of that size belong on the streaming method.

**Fix.** Replace `create()` with `create_stream()`. Streaming doesn't oblige your code to handle individual events. When only the finished message matters, leave out the event loop:

```rust
let question = MessageParam::user("Write a detailed guide to sourdough baking.");
let params = MessageCreateParams::builder()
    .model(Model::ClaudeOpus5_6)
    .max_tokens(64_000)
    .messages([question])
    .build();
let stream = client.messages().create_stream(params).accumulate().await?;
let message = stream.final_message().await?;
```

**Why this works.** On its own, `create_stream()` returns events as they come in. The `accumulate()` call, placed ahead of `.await`, tells the SDK to build the whole message too. Awaiting `final_message()` then yields that message.

**If the long reply is no longer needed.** A user may leave before a long generation completes. To abandon the work, drop the stream. Dropping is how the Rust SDK cancels a stream and any other unfinished request.